The task-management skill in Anthropic's productivity plugin defines two line formats for entries in `TASKS.md`. An open task uses an empty checkbox and a bold title, followed by context, the person it is for and the due date. Sub-bullets hold any additional details. A completed task uses a checked box, a struck-through title and a date:

```markdown
- [ ] **Task title** - context, for whom, due date
- [x] ~~Task~~ (date)
```